**Q: What login and user-management controls come with Claude.ai and Claude Cowork for enterprises?**

Anthropic's Claude for legal adoption roadmap lists four identity and access controls that Enterprise plans include:

- SSO (single sign-on) via SAML
- SCIM for user provisioning
- Role-based access controls
- Admin-managed plugin marketplaces

The controls apply to both surfaces, Claude.ai (web and desktop chat) and Claude Cowork (the desktop application). In the roadmap's three-phase rollout of foundation, pilot and scale, Anthropic says enterprise controls for SSO and SCIM, along with audit logs and custom data retention, need to be configured in the first phase, before a Claude pilot program launches.